Can an application tell Claude "your tool input was broken JSON" and carry on? Not while streaming through the beta tool runner of the Claude TypeScript SDK, if the JSON is entirely unparseable. The tool call was left unfinished, so there is nothing to attach a reply to. The workable response is to send the same turn again through a replacement runner, `client.beta.messages.toolRunner({ ...runner.params })`, limiting consecutive retries. The reply that cannot be used is an `is_error` result, and the missing piece is the incomplete `tool_use` block's `tool_use_id`.